Putting the Model Context Protocol (MCP) project ahead of an employer's interests is a formal requirement for anyone who stewards one of its areas. Such a person has spent at least six months as a Member contributing steadily, and has led or owned something concrete: an SDK, a tool, a documentation area, a working or interest group, or a significant initiative. Familiarity with the roadmap, the design principles and real-world use of the area is expected, as is finished security and governance onboarding. Those criteria define who can become an MCP Maintainer.